A coding instructor, Noor, records screencasts with Claude Code and finds the spinner tips distracting. She already ships a small mod to her recording setup and wants it to switch the tips off while leaving every other setting alone.

A `settings.read` hook does this by spreading the `value` from `next(e)` and setting one key:

```javascript
on('settings.read', async ($, e, next) => {
  const read = await next(e)
  if (e.source || !read.value) return read
  return { value: { ...read.value, spinnerTipsEnabled: false } }
})
```

The `if` line passes through reads of a single source, so only the merged settings change, and passes through a `{ deny }` from a later hook, which has no `value`. Claude Code v2.1.304 or later is needed for the hook to affect Claude Code's own reads. On a Team or Enterprise login or a managed machine, the built-in guard can skip it in a mod she installs or loads with `--plugin-dir`.